**Claude Tag and confident but wrong answers**

Claude Tag, the Claude app that answers `@Claude` mentions in Slack, can be wrong, including when it sounds certain. Its most common wrong answer in Slack is an incomplete one. In that case Claude queried one source or one date range and then reported the result as if it were the whole picture. A confident tone from Claude Tag therefore doesn't show that it covered every relevant source or the full period.